# Decision Guide: Which Zoom Configuration Endpoint Do You Need?

The Zoom Users API exposes configuration at both user level and group level. This guide follows the endpoint inventory in the Zoom plugin's Users API reference, part of Anthropic's knowledge-work-plugins repository. Names in parentheses are operation IDs.

**If the change concerns one person's settings,** use `/users/{userId}/settings`. GET reads them (`userSettings`) and PATCH updates them (`userSettingsUpdate`). To see what the person is permitted to do, call GET `/users/{userId}/permissions` (`userPermission`).

**If the change concerns a group,** pick one of three paths, each read with GET and updated with PATCH:

- `/groups/{groupId}/settings` holds the group's settings.
- `/groups/{groupId}/lock_settings` holds its locked settings.
- `/groups/{groupId}/settings/registration` holds its webinar registration settings.

**If you are handling image or background files,** the methods are POST to upload and DELETE to remove. A user's profile picture lives at `/users/{userId}/picture` (`userPicture` to upload, `userPictureDelete` to delete). Virtual Background files exist at both levels. For a user, the path is `/users/{userId}/settings/virtual_backgrounds` (`uploadVBuser`, `delUserVB`), and for a group it is `/groups/{groupId}/settings/virtual_backgrounds` (`uploadGroupVB`, `delGroupVB`).

**If you want to change devices or templates,** the inventory offers no write operation for them. A user's collaboration devices can be listed with GET `/users/{userId}/collaboration_devices` and examined one at a time with GET `/users/{userId}/collaboration_devices/{collaborationDeviceId}`. Meeting summary templates come from GET `/users/{userId}/meeting_summary_templates`, and the detail of one meeting template comes from GET `/users/{userId}/meeting_templates/{meetingTemplateId}`. All four are read-only.